For a travel-journal app's admin panel, a developer is building a "pause account link" switch that staff could flip off and back on. Sign in with Claude (beta) does not support that reversal through unlinking. The link is a sign-in connection, the record that lets the app get new ID tokens for a user without another sign-in, and an unlink of it can't be undone. To link again, the traveler has to sign in and approve offline access, the permission that lets the app keep its access. That sign-in makes a new connection; the old one does not come back. The control is better built as a one-way "Unlink" action, and any "reconnect" button should send the traveler to sign in with Claude and approve offline access.